Previously accepted ZDR terms may or may not be enough for a company that wants to offer zero data retention (ZDR) on Claude to its end customers, meaning its own customers. The way to find out is to ask the Anthropic account team whether new terms have to be accepted. Amazon Bedrock has a specific rule: if the company already accepted the same version of the terms that the Verification Portal shows, it doesn't need to accept them a second time.